An on-call administrator, Ren, gets paged because a health check that lists Claude models has started failing. The log line records only "400". He searches the response headers for a reason and then starts matching words in the raw body text.

There is a fixed place to look. For the Claude API's List Models endpoint (`GET /v1/models`), an endpoint-specific error code is the value of `error.details.error_code` in the response body. That means the `error` object, then its `details` object, then the `error_code` key.

The values listed for this endpoint are `organization_on_hold` and `claude_code_key_creator_not_member`, each sent with HTTP status 400. Ren changes the health check to parse the JSON body and log that nested field beside the status. The endpoint can also return the general HTTP errors common to every method, so the check logs the full body too.